The kickoff `user.message`, the event that starts an agent working in a Claude Managed Agents session, is always sent after the event stream is open. Sent earlier, it may be processed before your consumer is attached, and the agent's first events are missed. The TypeScript order is stream, send, iterate:

```ts
const stream = await client.beta.sessions.events.stream(session.id)
await client.beta.sessions.events.send(session.id, {
  events: [{ type: 'user.message', content: [{ type: 'text', text: 'Hello' }] }],
})
for await (const event of stream) { /* ... */ }
```